The Bubble MCP, the beta connection through which Claude builds apps on the visual app builder Bubble, has tools beyond those whose names begin with `create_`. Four of them in Bubble's Claude marketplace listing are:

```
check_app_issues
check_node_issues
apply_changes
acknowledge_undo_recovery
```

Two of these names refer to checking for issues, one to applying changes and one to acknowledging an undo recovery.